**Q: It's fine to chain a skill's reference files, with SKILL.md pointing to one and that one pointing to the next, right?**

Avoid that, says the skill-creator skill in Anthropic's financial-services repository. Reference files are documentation that gets loaded into context as needed, and the guide warns against nesting them deeply. Keep references one level deep from SKILL.md, the skill's main file, so that every reference file is linked directly from it. A second guideline covers long references: any file longer than 100 lines should include a table of contents at the top, so Claude can see the file's full scope when previewing it.